Each morning, Diego pastes the same paragraph about build commands and naming conventions into Claude Code. He also keeps a longer note about database migrations that matters only when migration files are involved.

The daily paragraph belongs in `CLAUDE.md`, the Claude Code file for project context and conventions. Its instructions load every session, so the pasting stops. The migration note fits a rule: `rules/*.md` files hold topic-scoped instructions and can optionally be path-gated. A rule with `paths:` frontmatter loads on demand for matching files, while a rule without it loads at session start.

Both kinds of file work at project or global scope. Diego puts `CLAUDE.md` at the repository root and the rule in `.claude/rules/`, then commits both for his team. Personal conventions for all his projects go under `~/.claude/`.